A freelance developer is embedding Zoom meetings in a yoga studio's booking site. Something is broken, and she wants a short checklist before she spends an afternoon stepping through code. Anthropic's knowledge-work-plugins GitHub repository has one. The Zoom plugin, under `partner-built/zoom-plugin`, includes the "Meeting SDK Web Component View 5-Minute Preflight Runbook", which opens with the instruction "Use this before deep debugging." It sits at:

```
partner-built/zoom-plugin/skills/meeting-sdk/web/component-view/RUNBOOK.md
```

She also wonders whether the skill depends on this file. The runbook answers that directly: it is an operational convention, recommended but not a required skill file. The skill's entrypoint is `SKILL.md`. She can treat the runbook as a first pass of checks on her Web Component View integration and move to deeper debugging afterwards.